**Decision guide: handling a request with the S&P Global tear-sheet skill**

The tear-sheet skill in the S&P Global plugin (anthropics/financial-services on GitHub) produces a short Word document about one company. Four questions settle how a request is handled.

**1. Does the request call for the skill?** It does if the user wants a company snapshot, fact sheet, one-pager, profile, overview document or tear sheet, and a named company or ticker strengthens the match. A request phrased by purpose counts too: an equity research summary, an M&A company profile, a corporate development target profile, or a prep document for a sales/BD meeting. Any concise financial summary of a single company falls within scope.

**2. Is the company public or private?** Either answer is fine, since the skill works for both.

**3. Has the user named an audience?** The choices are equity research, investment banking/M&A, corporate development, and sales/business development. If none was specified, the skill tells Claude to ask.

**4. What does the audience change in the header?** The specific fields vary by audience, as set out in the header spec of the matching reference file. The structure does not vary. A navy banner runs the full page width with the company name in white. Beneath it sits a two-column table with no borders or shading and 50% column widths. Company identifiers (ticker, HQ, founded, employees, sector) go on the left, and financial identifiers (market cap, EV or enterprise value, stock price, shares outstanding) go on the right. Each field shows a bold label and a regular-weight value on one line.